`ZoomVideoSDKDelegate not found` is a Java compile error that can appear when building a Zoom Video SDK Flutter app for Android. The fix given in the Zoom plugin's Flutter setup guide is to add five Zoom Android artifacts to the app module's dependencies. The guide lists each of them at version 2.3.10:

```kotlin
dependencies {
  implementation("us.zoom.videosdk:zoomvideosdk-core:2.3.10")
  implementation("us.zoom.videosdk:zoomvideosdk-videoeffects:2.3.10")
  implementation("us.zoom.videosdk:zoomvideosdk-annotation:2.3.10")
  implementation("us.zoom.videosdk:zoomvideosdk-whiteboard:2.3.10")
  implementation("us.zoom.videosdk:zoomvideosdk-broadcast-streaming:2.3.10")
}
```